A woman who runs a pottery studio wants a website with several pages, a contact form and a menu that works. She has no wish to spend her evenings rewriting instructions to an AI tool until the result looks finished.

Rocket (Rocket.new) is built for that kind of request. It is a small software company in India that builds on the Claude Platform, and it generates websites and web applications from a single natural language prompt, meaning an ordinary written description rather than code. The output is a multi-page site with working forms, navigation and design decisions already built in. Anthropic's case study of the company describes this as Rocket's alternative to making users iterate their way to a finished product. The studio owner would describe what she wants once, and Rocket would generate the site from that description.